**`requireCoworkFullVmSandbox` and device policy**

`requireCoworkFullVmSandbox` is a setting in the Claude Desktop managed configuration. When it is set, the Claude Code behind a Cowork session runs inside a virtual machine, called a full VM sandbox. The device's MDM policy and managed settings file aren't present in that virtual machine, so Claude Code has no device policy to read. Remote Cowork sessions have the same gap for a different reason: they run on Anthropic-managed VMs.